A report due at 9 a.m. that depends on asynchronously processed Claude requests should be scheduled around the worst case, which is a full 24 hours. The usual wait is far shorter, since the majority of jobs finish inside 1 hour, but that figure covers most jobs and not all of them. Both numbers belong to the Message Batches API, which runs Messages API requests in batches.